A hiring packet, as Claude builds it in Claude Cowork, is a set of three documents for an open role: the job post, an interview guide and a screening rubric. Claude Academy's nonprofit hiring tutorial shows Claude producing this packet for an operations manager who is recruiting a development associate. The packet comes first in the tutorial, before the manager makes her hire.